Configuration for the Zoom Video SDK in a React Native app is supplied by placing the app inside a provider component. In the example from the partner-built Zoom plugin's setup guide (Anthropic's knowledge-work-plugins repository), the domain is `zoom.us`, logging is enabled, and an iOS app group is filled in if one is needed. These values go in the `config` prop of `ZoomVideoSdkProvider`:

```tsx
<ZoomVideoSdkProvider
  config={{
    domain: 'zoom.us',
    enableLog: true,
    appGroupId: '<ios-app-group-if-needed>',
  }}
>
  <App />
</ZoomVideoSdkProvider>
```